**Q: Customer replied to some of our questions and ignored the others. I gather rfq-to-quote carries on with that. And what if they send a whole revised RFQ?**

You gather correctly. The rfq-to-quote skill in the Claude for Manufacturing plugin treats partial answers as normal: the chain re-scores its provisional bid/no-bid recommendation on what arrived and keeps the unanswered questions open. A revised RFQ arriving mid-chain is handled differently. The revision supersedes the original, and the chain resumes against the revision rather than running twice, so you don't end up with parallel runs for the old and new versions.